A freelance technical writer is about to join a client's software project. The client mentions that all tasks and code history live in one tool from a company called Nulab, and the writer wants to know what sort of tool that is before the first meeting.

The tool is Backlog. The Backlog MCP Server listing in the Claude marketplace describes Nulab's Backlog as "a project management, issue tracking, and Git/SVN platform used by teams worldwide." That description names three functions: managing projects, tracking issues, and working with Git and SVN, which are version-control systems. The statement that teams worldwide use it is the listing's own claim. Backlog MCP Server itself is the plugin that connects Claude to this platform.